**We temporarily omit early thinking blocks when context is tight, then restore them once there's room. They're the original, unmodified blocks, so that's harmless, isn't it?**

No. On Claude API models with preserved thinking, including Claude Fable 5.2 and Claude Opus 5.5, each `thinking` block's `signature` is tied to the conversation that produced it. Dropping a run of the oldest blocks is allowed, but the removal has to be permanent. Putting a removed block back invalidates the thinking the model produced while it was gone, even though the restored block is unchanged.

Treat every removal as final: record that it happened, and make sure each later request sends the history without those blocks.